After every prompt edit, the developer of an email-sorting assistant on the Claude API opens fifty outputs and marks each good or bad by eye. She wants that judgement turned into something repeatable that yields a number.

The piece she needs is a grader: the function in an eval that turns a model output into a score. It can be an exact match, which compares the output with an expected answer; a unit test; an end-state check, which inspects what an agent left behind in its environment; or an LLM judge, where a model does the scoring. For folder labels such as "billing" or "spam", an exact match against the expected label fits, provided both sides are normalised for whitespace and casing. If the assistant later moves messages itself, an end-state check can confirm where they landed.